`run_velocity_analysis` is a function defined in the veloVI reference of the scvi-tools skill, in Anthropic's bio-research plugin, that performs a complete RNA velocity analysis with veloVI. It takes an AnnData object holding spliced and unspliced count layers, the names of those two layers, the number of velocity genes and the number of training epochs. It operates on a copy made with `adata.copy()` and returns the AnnData with velocity along with the trained model.

```python
def run_velocity_analysis(
    adata,
    spliced_layer="spliced",
    unspliced_layer="unspliced",
    n_top_genes=2000,
    max_epochs=500
):
```